**Q: `claude agents` refuses to open a row: `Can't open — this session is running in another terminal`. Why?**

The row is a stopped background session whose conversation you resumed in another terminal. Claude Code v2.1.248 made agent view refuse to open such a row with that message. The release also changed the display, so the row shows `Open in a terminal` instead of appearing under `Working`.

The refusal replaced a riskier outcome: before v2.1.248, opening the row started a second process writing to the same conversation. The conversation is live in the terminal where you resumed it, so continue there. Agent view is in research preview.